**Finding only restricted or banned user profiles**

To see just the restricted and banned user profiles in an organization, filter the Claude API's List User Profiles endpoint (`GET /v1/user_profiles`) by sending `enforcement_status[]` twice, once per value. The remaining accepted values are `unrestricted` and `pending`. Check the beta header before using the filter: a request made with `user-profiles-2026-09-04` or an older beta header gets `invalid_request_error` when it includes this parameter.

```http
GET /v1/user_profiles?enforcement_status[]=restricted&enforcement_status[]=banned
```